Get Current Organization, a beta endpoint of the Claude API, can be called from a shell with curl. The command targets `https://api.anthropic.com/v1/organizations/me` and adds two headers: the optional `anthropic-version` header and an `Authorization` header with the API key as a bearer token. It returns information about the organization associated with that key.

```bash
curl https://api.anthropic.com/v1/organizations/me -H 'anthropic-version: 2026-10-21' -H "Authorization: Bearer $ANTHROPIC_API_KEY"
```